Dana teaches piano and pays for a personal Claude Pro subscription. Her brother, who builds software on the Anthropic API at his company, told her how his data is handled, and she assumed the same rules applied to her. That assumption may mislead her, because the two are documented separately. The Anthropic Privacy Center article "Is my data used for model training?" is written for consumer products such as Claude Free, Pro and Max. It also applies when an account on one of those plans is used to run Claude Code. Commercial products, with Claude for Work and the Anthropic API as examples, have their own separate article. Dana should read the consumer article for her Pro account, while her brother's API work falls under the commercial one.